**Q: What does srt do on Linux when a read-deny glob hits a directory it can't list?**

Anthropic Sandbox Runtime (srt) denies that directory as a whole. Nothing beneath the mount that hides it is bound back, not even `allowRead` or `allowWrite` paths, because srt cannot find what the pattern matches under them. The same treatment applies to an entry that might be a directory: one the file system lists without a type and that cannot be looked at either. A `denyRead` entry that cannot itself be inspected, for instance because its parent is readable but not searchable, or that leads to `/`, hides the nearest directory above it instead, in the same way.